A computer science student reading Claude Code's published mods wants to try the organization security guard on his own laptop. He plans to copy its folder and load it locally, expecting it to fence off his other plugins.

Loading works, since `sec-default` is a plugin folder like any other, but with `--plugin-dir` it will not fence anything off. Its one move that matters is `next.to`, which continues an event past the user tier where person-installed plugins sit:

```ts
next.to(e, "append")
```

That call is refused outside a managed tier. A copy loaded with `--plugin-dir` is seated as a plugin that can only pass, handing each event along unchanged:

```ts
next(e)
```

The working seat is one the CLI gives it in the prepend tier, for example on a machine with managed settings or for a Team or Enterprise organization.